PingFederate's attribute contract system can carry the email bound for Claude through several layers: LDAP source → IdP adapter → adapter contract → SP connector → assertion. A mismatch at any one of them means the wrong value reaches Claude, which needs the SSO-asserted email to match the SCIM-provisioned email exactly. Admins of Claude Enterprise plans or Console organizations using SCIM should therefore trace the email attribute end-to-end when logins fail to match seats.